The **Hooks ignored** badge appears in the Team table on the Desktop usage page of the Enterprise Admin Console, which shows settings downloads while **Report desktop usage to this organization** is on. While the saved JSON or any group's JSON has hooks, the badge marks a download by a Claude Code version before 2.1.336. The table shows a member's latest such download if it's the member's last download, or if it came in the 24 hours before the last download.